With `workspace_id` set, `client.organization.api_keys.list` in the Claude Admin API's Python SDK leaves out keys scoped to the organization, meaning keys that can work in several workspaces. No workspace ID brings them back, so looping over every workspace still misses them. The default workspace's ID is no exception: it matches only keys scoped to the default workspace. Without the argument, the list covers every Developer API key that the calling credential can list.

```python
client = anthropic.Anthropic()

for api_key in client.organization.api_keys.list(limit=10):
    print(f"{api_key.id}: {api_key.name} ({api_key.status})")
```